**Q: I keep a minimum balance in my account. If the bills due would push me under it, I assume the ap-processor skill quietly shrinks the batch so it fits?**

It should not do that quietly. In Anthropic's Small Business plugin, the ap-processor skill treats that minimum as the owner's stated floor. If a proposed payment run would take the balance below the floor, Claude is told to say so before asking for approval and to offer a trimmed version of the run.

What the skill forbids is presenting a smaller run without explaining what was held back. Its Payment Run reference gives the reason: "the owner needs to know a vendor is waiting." You should therefore hear about the shortfall, the trimmed option and the bills held back.